"Tool not found" errors keep appearing in the logs of a running-coach app that checks the forecast before suggesting a route. Its code looks for Claude's tool call in the first piece of each streamed reply and sometimes finds a sentence there instead.

A streamed Messages API response is a series of content blocks, each identified by an `index`, and a text block can come ahead of the tool call. In a sample `get_weather` stream from `claude-opus-5`, the order is:

1. A `text` block opens at index 0 and streams `text_delta` events that spell "Okay, let's check the weather for San Francisco, CA:".
2. `content_block_stop` closes index 0.
3. A `tool_use` block opens at index 1.

The fix is to read `content_block.type` on each `content_block_start` event and route deltas by their `index`, with no assumption that index 0 is the tool call.